**When Claude Opus 4.8 answers but no fallback block appears**

Suppose a conversation uses `model="claude-fable-5"` with server-side fallback (beta, Claude API and Claude Platform on AWS), and a safety classifier block sends one turn to Claude Opus 4.8. A later turn may be sent directly to Opus 4.8 because of that earlier switch. No change of model happens inside that later response, so the `{"type": "fallback"}` block that normally marks a switch point is absent. Detection logic built on those blocks alone overlooks the turn, and `usage.iterations` should be checked instead. This case is called a sticky-served turn.